Before launching a large batch of Claude API calls, a backend developer named Joon has been guessing how much traffic his organization is allowed by sending requests until something gets refused.

He can look the limits up. According to a reference answer in the evaluation set of the Claude Cookbook guide "Retrieval augmented generation" (July 2024), API rate limits can be viewed in the Rate Limits tab of Anthropic's Developer Console. The guide's judge, Claude 3.5 Sonnet, treated "Claude Console" as a minor difference in terminology for the same interface. Joon opens the console, selects the Rate Limits tab and plans his job around what it shows. The same guide notes that running its evaluations in full may hit rate limits depending on usage tier, which makes the tab worth checking before a long run.